`/research-equity` is a command in the LSEG Financial Analytics Plugin, a partner-built plugin kept in Anthropic's `anthropics/financial-services` GitHub repository. It generates a comprehensive equity research snapshot of a company. The snapshot brings together four kinds of information: analyst consensus estimates, historical financials, price performance and macroeconomic context. To collect them, the command relies on LSEG tools for quantitative analytics, historical pricing and macroeconomic data. Its definition lives in the file `plugins/partner-built/lseg/commands/research-equity.md`.